**When the grader keeps flagging the wrong things**

Feedback full of style nits, issues that existed beforehand and requests beyond the scope of the job points to a grader that was never told where to stop. The remedy has two parts: state explicitly which matters are out of bounds, and instruct the grader to check each finding itself before reporting it. In a rubric for Outcomes, part of the Claude Managed Agents beta, the list of things to ignore is the no-fire list.